PostHog, an all-in-one platform for building successful products, is a partner destination for OpenTelemetry traces from the Claude API and the Anthropic SDK. Mixpanel is another partner on Anthropic's list, and its role is to receive Claude OTel traces tied to your users. OTel is the short name for OpenTelemetry, the vendor-neutral standard these traces follow, and both platforms are among the 19 partners Anthropic names.